# How to block, allow, or turn off claude.ai connectors in Claude Code

Claude Code fetches claude.ai connectors itself and loads them as MCP servers. An administrator has three ways to control those fetched connectors.

## Block one connector by display name

Add a `serverName` entry to `deniedMcpServers`, the list of MCP servers that Claude Code blocks:

```json
{
  "deniedMcpServers": [
    { "serverName": "claude.ai Slack" }
  ]
}
```

This works because the denylist takes any non-empty string as a `serverName`, provided it has no leading or trailing whitespace. The entry blocks the Slack connector listed under exactly that name. A connector's display name can change, and a renamed connector no longer matches.

## Allow one connector

The same string can't go into `allowedMcpServers`, where `serverName` is restricted to letters, numbers, hyphens, and underscores. Use a `serverUrl` entry containing the connector's URL instead. That advice covers connectors Claude Code fetches on its own. Connectors that a cloud host delivers to self-hosted sessions call for their own set of entries. The allowlist doesn't filter claude.ai connectors in the desktop app's local and SSH sessions, and in cloud sessions a connector can have a different URL that the entry doesn't match.

## Turn off all of them

The `disableClaudeAiConnectors` setting switches off every claude.ai connector that Claude Code fetches itself, which avoids listing them one at a time.

## A limit of name matching

Treat `serverName` as a convenience in both lists, since it is not a security control. Users assign their own labels, so any server can be named `github`, and connector display names are not fixed. Restricting which servers can run takes `serverCommand` and `serverUrl` entries in a managed allowlist.